**Q: How does hookify get installed? I also have a local copy on disk that I'd like to try out by hand.**

According to its README, the hookify plugin, which creates custom hooks from markdown rule files, is part of the Claude Code Marketplace. It should be auto-discovered when the marketplace is installed.

For manual testing of a local copy, load the plugin by passing its directory to the `--plugin-dir` flag:

```bash
cc --plugin-dir /path/to/hookify
```

Replace `/path/to/hookify` with the location of the plugin folder on your machine. In Anthropic's claude-plugins-official repository, that folder is `plugins/hookify`.